`/market-trends <industry>` is a slash command in the research-agent demo, a multi-agent research system in Anthropic's GitHub repository anthropics/claude-agent-sdk-demos. The command researches current market trends in a specific industry or domain, which the user supplies as its argument. Its definition is a Markdown file at `research-agent/.claude/commands/market-trends.md`. The demo's README lists it beside `/research <topic>` and `/competitive-analysis <company>`, with the short description "Research industry trends".